**How to Get a First Answer from Windsor.ai for Finance**

Windsor.ai for Finance is a Claude plugin from Windsor.ai for reporting on payments, subscriptions and accounting. These steps lead from adding it to a first revenue report.

1. **Add the plugin.** Its Claude marketplace page has an "Add to Claude" link. The plugin includes a connector called Windsor Finance, which connects to mcp.windsor.ai.

2. **Set it up with the finance-get-started skill.** This skill's job is to set up Windsor.ai for Finance and get the user to a first answer. It covers signing in to the Windsor.ai finance MCP server. It also covers connecting Stripe, QuickBooks, PayPal, Xero, Chargebee or Braintree, or reconnecting one of them.

3. **Run a ready-made report.** The plugin supplies this command:

```
/revenue-report
```

The report shows weekly gross revenue, refunds and net revenue, set against the previous period. Its data can come from Stripe, PayPal, Braintree, Chargebee, QuickBooks or Xero.

4. **Ask further questions.** The finance-insights skill reports, ranks, compares and trends finance performance across all six platforms through Windsor.ai. It is meant for moments when the user asks about topics such as revenue, charges and refunds, so a follow-up question about the refunds in the weekly report falls within its scope.